Saving a Claude Managed Agents session file (beta) to disk in C# involves a check, a request and a copy. The check passes over any listed file whose `Downloadable` property isn't `true`. The copy moves bytes from `await download.ReadAsStream()` into a local file stream with `CopyToAsync`. The request between them is `Download` on `client.Files`, while the listing that supplies `file` is under `client.Beta.Files`.

```csharp
using var download = await client.Files.Download(file.ID);
await using var target = File.Create(file.ID);
await (await download.ReadAsStream()).CopyToAsync(target);
```